**Two list-based Deepline skills compared: `build-tam` and `deepline-ads-audiences`**

Both of these skills belong to the Deepline plugin in the Claude marketplace, and both involve lists. One creates a list from filters, while the other begins with a customer list that already exists.

| | `build-tam` | `deepline-ads-audiences` |
|---|---|---|
| Input | ICP (ideal customer profile) filters | A customer list |
| Steps | Sizes the audience, sources companies, then finds contacts at those companies at scale | Matches the list against first-party records |
| Result | A Total Addressable Market list | Google Customer Match or Meta Custom Audiences |

The order inside `build-tam` runs from broad to narrow. Audience sizing comes first, company sourcing second, and contact finding third, with contacts drawn from the companies that the filters produced.

For `deepline-ads-audiences`, the options differ by ad platform. New audiences can be created as either Google Customer Match or Meta Custom Audiences. Replacing an existing audience is listed for Meta only.

Deepline's marketplace listing attaches two warnings to the plugin. Outreach is governed by the unsubscribe rules of the user's sending platform, which is relevant to anyone who writes to contacts found through `build-tam`. The listing also says that plan comparisons may promote Deepline's paid plans.